Priya runs platform engineering at a logistics company. Developers there have started dropping their own skills, agent definitions, hook scripts and tool servers into home folders and repositories, and she wants Claude Code to stop picking those up on company machines.

The Claude Code setting for this is `strictPluginOnlyCustomization`. It blocks four kinds of customization when they come from user and project sources: skills, agents, hooks, and MCP servers. Priya can't ask each team to add it to `.claude/settings.json`, because its scope is managed settings only, meaning the settings an organization deploys. The key is unset by default, so until she deploys it nothing is locked. To lock all four kinds at once, she puts this in `managed-settings.json`:

```json
{
  "strictPluginOnlyCustomization": true
}
```